Cheap retries and data that is never stale are the benefits that the Linear × Claude Managed Agents setup guide (anthropics/claude-quickstarts) credits to one rule: "Push the signal, pull the data." The push contains only an event type and a session ID, `{type, id}`. The receiver then pulls the agent's output with `sessions.events.list(id)` and the session's metadata with `sessions.retrieve(id)`. The event built this way on purpose is Anthropic's `session.status_idled` webhook, which the guide likens to a doorbell.